## Self-test: predict what the self-hosted memory worker does

Each scenario involves a Claude Managed Agents session in a `self_hosted` environment, served by `EnvironmentWorker` from the Python, TypeScript or Go SDK, with memory stores mounted under `/mnt/memory/`.

**1. A session attaches one writable store and one with `access: "read_only"`. How are the file tools configured?**
Both directories join `allowed_roots`, and the read-only store is listed in `read_only_roots` as well. The agent reaches memories through the standard `read`, `write`, `edit`, `glob` and `grep` tools.

**2. Two sessions in separate sandboxes share a store. One saves a note, and a moment later the other greps for it and finds nothing. Is something broken?**
Not necessarily. Self-hosted sync runs on an interval, so the note appears only once the writer and the reader have each synced, typically in well under a minute. Cloud sessions would see it almost immediately.

**3. A session finishes normally. What follows?**
The worker performs one last sync, spends up to 30 s flushing pending uploads, and removes the store directories.

**4. The worker is cancelled halfway through. Are the agent's edits gone?**
No. Cancellation skips the final sync, but changed files are still uploaded and the directories still removed.

**5. The worker process is killed on a host that will be reused. What remains to be done?**
No teardown ran, so the store's directory is still under `/mnt/memory/`. Delete it before the next session that attaches that store. Any edits in it that had not synced are lost.